**The agent's turn after `workflow_run.status_ended`**

After `workflow_run.status_ended` in Claude Managed Agents (beta), the session's agent gets a turn to read how its workflow run, the execution of the multi-agent program it wrote, ended. At the budget, or while the primary thread waits on your client, that turn comes later. After an interrupt it might not come, so send a `user.message` or read the event's `result` yourself. After an archive or termination it doesn't come. With async tools, the agent can read how a run ended while a call waits on your client.